**What goes in `messages` when nothing finished before the pause?**

*Building the follow-up request for a paused Claude batch job. Normally I append Claude's output. This time no block was complete. Add an empty assistant message?*

Leave it out. In a Message Batch with Resumable Messages (beta, header `resumption-2026-10-08`), a resuming request normally ends with one `assistant` message holding the `content` blocks (`Content` in C# and Go) from every response in the turn, because Claude needs its earlier output to continue. When no block is complete yet, you add no message at all. In both cases the request sends the resumption token back in its `params`:

```json
"resumption": { "type": "enabled", "token": "Er0BCkYIBxgC..." }
```

Keep streaming off for this request, since batches don't support it.